**Q: I've maintained audit tooling for years, so I want specifics. When claude-md-improver checks a CLAUDE.md against the repo, must it really execute every documented command?**

No, actual execution is not required. The assessment process of the claude-md-improver skill (CLAUDE.md Management plugin, anthropics/claude-plugins-official) words that check as "Run documented commands (mentally or actually)", so reasoning through a command is allowed alongside running it.

That check is one of three in the cross-referencing step, where the CLAUDE.md file is compared with the actual codebase. The second is checking whether the files it references exist. The third is verifying its architecture descriptions. Cross-referencing is step two of the process, after the file is read completely and before each criterion is scored.